A quality engineer has had Claude help write up a defective batch. She opens her team's shared Microsoft 365 documents expecting to find the write-up saved there, and it is absent.

This is the default behavior described in the README of Claude for Manufacturing, a plugin in Anthropic's claude-plugins-official repository. The plugin uses Microsoft 365 for documents, mail and the export folder, and Microsoft 365 is read-only by default. Outputs therefore come back to the user as files and pages that the user places themselves. The engineer takes the returned write-up and puts it where her team keeps such records.

The README names one exception: the plugin's two dashboards. Those are not handed back for placing and instead live privately in the user's own Claude artifact store.

The plugin is a reference implementation, not actively maintained or monitored, and provided AS IS without warranty.